**Q: I'm designing an offline transcription job over an S3 archive with Zoom's tools. What commonly goes wrong with that kind of setup?**

Two of the common failure points listed in the Zoom plugin's Scribe Transcription Pipeline use case apply directly. The plugin is partner-built for Claude and lives in the GitHub repository anthropics/knowledge-work-plugins.

The first is choosing RTMS for offline archive transcription. The plugin points to its `rtms` skill for live media streams, while background transcription of an S3 archive is a job for Zoom AI Services Scribe.

The second is expired S3 credentials for batch jobs. Batch mode is the Scribe variant for long recordings or many files, submitted through `POST /aiservices/scribe/jobs`.